# Four matter-workspace commands compared: `list`, `switch`, `close` and `none`

The ip-legal plugin in Anthropic's claude-for-legal repository includes a matter-workspace skill for practitioners who handle several clients. A matter workspace is a folder, `matters/<slug>/`, that keeps one client's or engagement's context apart from the rest. The slug is the matter's short lowercase, hyphenated name. Which matter is active is recorded on the `Active matter:` line of the practice-level CLAUDE.md, the plugin's practice profile.

| Command | Checks first | Effect on `Active matter:` | Other results |
|---|---|---|---|
| `/ip-legal:matter-workspace list` | Enumerates `matters/*/matter.md` and reads each file's front-matter or first few lines for status | Marks the active matter with `*` in its table | Prints a table; shows `_archived/*` under a separate "Archived" heading if any exist |
| `/ip-legal:matter-workspace switch <slug>` | That `matters/<slug>/matter.md` exists | Edits it to `Active matter: <slug>` | Shows the matter.md summary |
| `/ip-legal:matter-workspace close <slug>` | That `matters/<slug>/` exists | Sets it to `none — practice-level context only` if the closed matter was active | Appends a dated "Closed" entry to `history.md`; moves the folder to `matters/_archived/<slug>/` |
| `/ip-legal:matter-workspace none` | No folder check | Sets it to `none — practice-level context only` | Confirms with the user |

The table that `list` prints has six columns: Slug, Client, Matter type, Status, Opened and Active.

When `switch` finds no matter.md for the slug, it offers `/ip-legal:matter-workspace new <slug>` instead. When the file is there, the summary it displays lets the user check that the right matter is now selected.

Both `close` and `none` can leave the practice with no active matter. They differ in scope: `none` detaches from the active matter, while `close` also logs the closure and archives the folder.